One item on the QuickDesign skill's pre-generation checklist reads: "Is the prose describing things the references already show? (cut and let the references do the work)". It directs Claude to look over a draft prompt for the QuickDesign CLI and delete wording that repeats what the attached reference images already depict. The skill, published in the anthropics/claude-plugins-community repository, says verbose prose dilutes the reference signal and that prompt text should be kept for action and setting.